Fatima, an identity administrator at a university, keeps a spreadsheet of which research engineers are allowed to use Claude and updates it by hand. She would prefer that people log in with the campus accounts they already have.

The Claude apps gateway handles this through the `oidc` section of `gateway.yaml`. This required block connects the gateway to an identity provider (IdP), the system that authenticates users, over OpenID Connect (OIDC). It covers the issuer, the client and the claim mapping, and it decides who can sign in.

Fatima registers an OAuth client with the campus IdP and enters the issuer and client details under `oidc`. Where a `client_secret` is used, it shouldn't be written directly in the file; she references it as `${VAR}` or `${file:/path}`, which the gateway resolves at boot.